**The failed state after a shutdown**

In Claude Code agent view (research preview), "failed" is the state shown after a machine shutdown for a running background session that last made progress within 48 hours and doesn't qualify for `Needs input`, the state for sessions that were waiting on you or still processing your answer. A failed session restarts from its saved conversation when you attach to it or reply to it. To get the interrupted work moving again, send the session a reply that asks it to continue.